**Which field to read for a deleted vault's ID**

After a vault is deleted through the Claude API, its `vlt_...` ID shows up twice in the response, once under `vault_id` and once under `id`. The two values always match. The field to read is `vault_id`, since its twin is on record as deprecated. That deprecated duplicate is the `id` field of `BetaManagedAgentsDeletedVault`, the confirmation object returned by the beta Delete a Vault endpoint (`DELETE /v1/vaults/{vault_id}`).